**Claude Academy: what was in place and what Anthropic described as still ahead**

Anthropic's post of August 20, 2026 on its approach to teaching and learning AI described Claude Academy, the company's educational resource for learning to use AI, both as something people could use that day and as a work in progress. The two can be compared.

**Available as of August 20, 2026**

- Instruction on using Claude, alongside product and model agnostic learning about how to work with AI and how AI works.
- Recommended courses based on a learner's areas of interest and completed learning.
- Tracking of course completion and badges.
- A feedback opportunity in every course, tutorial and use case, where learners can say what worked for them and how Anthropic can improve.

**Described as still ahead**

- The full realization of Claude as a learning partner. Anthropic said it believed Claude could be a "tremendous learning partner" and that it had big plans to bring that vision fully to life within Claude Academy, while conceding that a lot of work remained.
- Very personalized learning activities and exercises, which Anthropic said it would be able to deliver with Claude "at a scale that hasn't been possible before."

Right after setting out its plans and admitting how much was left to do, Anthropic addressed learners directly: "We welcome your feedback about what learning works best for you." The invitation covers all three kinds of Claude Academy material named in the post, since courses, tutorials and use cases each carry the chance to respond.